**Q: I gave my tool a JSON schema. Is there a Messages API feature to make Claude's arguments follow it?**

There is, and it's called strict tool use. It's a feature of the Messages API that you turn on so that Claude's tool input matches the JSON schema you defined for the tool. The tool input is the set of values Claude supplies when it calls your tool, which your code then uses to run it.

A backend rejecting a call is one of the typical problems after basic tool use works, and strict tool use is worth looking at when the input doesn't fit your schema. The Claude Academy course "Tool use with the Messages API" teaches how to turn it on.